**`error.details.error_code` in Delete File errors (Claude API)**

`error.details.error_code` is the field of the response body that holds the specific error code when the Claude API's Delete File endpoint, `DELETE /v1/files/{file_id}`, returns one. The dotted path describes nesting: `error_code` sits inside `details`, which sits inside `error`. Its listed values for this endpoint are `claude_code_key_creator_not_member`, `cmek_key_disabled`, `cmek_key_network_blocked` and `organization_on_hold`, each returned with HTTP status 400.